A Helm install for a catering company's order-management assistant failed during setup. The developer wants to see why and then try again from a clean state.

For MCP tunnels on Claude Platform (research preview), the Helm chart runs its setup component, which authenticates to the Tunnels API, as a pre-install hook Job. When that Job fails, it stays in the cluster so it can be inspected:

```bash
kubectl logs job/mcp-tunnel-setup -n mcp-tunnel
```

Helm doesn't manage hook resources, so the leftover Job has to be deleted by hand before a retry. Run both commands:

```bash
helm uninstall mcp-tunnel -n mcp-tunnel
kubectl -n mcp-tunnel delete job mcp-tunnel-setup
```

Read the logs before deleting the Job, fix what they reveal, such as an audience mismatch or a missing `workspace:manage_tunnels` scope, and then reinstall.